**Which Zoom events do I listen for to track Video SDK minutes live?**

Four of them, going by the real-time webhook method in the Zoom plugin's minutes-calculation guide (anthropics/knowledge-work-plugins): `session.started`, `session.ended`, `session.participant_joined` and `session.participant_left`. The sample is an Express handler on `POST /webhook` that switches on the event name and replies with HTTP 200:

```javascript
app.post('/webhook', express.json(), (req, res) => {
  const { event, payload } = req.body;
  switch (event) {
    case 'session.started':
      handleSessionStarted(payload);
      break;
    case 'session.ended':
      handleSessionEnded(payload);
      break;
    case 'session.participant_joined':
      handleParticipantJoined(payload);
      break;
    case 'session.participant_left':
      handleParticipantLeft(payload);
      break;
  }
  res.status(200).send();
});
```

Each event is passed to its own handler function along with the payload.